The Anthropic Terraform provider release announced on December 15, 2026 has breaking changes, because some arguments and attributes are now objects. Setting one of them as a string stops `terraform plan`. Comparing one with a string produces no error and can make Terraform change, destroy, or create resources. The provider's changelog in the `anthropics/terraform-provider-anthropic` repository has the full list and the steps.